Keeping a forum on topic is a job that a prompt-based filter on `claude-haiku-5-5` can handle. For a rollercoaster community, the rules block anything unrelated to rollercoasters, theme parks or the amusement industry, along with explicit violence, hate speech, illegal activities, spam, advertisements and self-promotion. They allow ride discussions, park reviews, news and rumors about new rollercoaster projects, and respectful debates. Mild profanity passes only when it is not directed at individuals. The Claude Cookbook recipe "Building a moderation filter with Claude" (March 3, 2024) stores these rules as `rollercoaster_guidelines`.